# File and Chat in /alts-brief: A Comparison

Anthropic's Claude for Financial Advisors plugin includes /alts-brief, a skill that yields two things: a written brief on a household's alternative investments and a chat reply that follows it. The skill's Summary-First Convention governs how the two relate.

| | The file | The chat reply |
| :-- | :-- | :-- |
| Opening | Executive Summary | The same Executive Summary sentences |
| Position table | After the summary | Left in the file |
| Flags | After the table, under their own heading | Left in the file |
| "For the advisor" questions | Asked | Asked again |
| Directions to go deeper | Not part of its listed contents | Two to four when the run produced something |
| Format question | Not part of its listed contents | Asked in the close |

The shared summary runs two or three plain-English sentences and covers how the alts stand against the investment policy statement (IPS) target. Claude does not write a second version for chat. When a platform pull returned nothing or the target is unknown, the summary states this in both places.

Order inside the file has a reason: flags refer to rows in the position table, so the table goes above them, and the separate heading serves an advisor with little time.

In chat, the summary is followed directly by the close, one short set made of the directions, the format question and the repeated questions. The format question asks whether the advisor wants a .docx or .pdf. Markdown is the first-pass deliverable, and the heavier formats are materially slower, so Claude creates one only on request. An open same-date data conflict changes the sequence: its blocking question is asked first, and the format question waits for the answer because a draft is not converted to .docx or .pdf.